The file `source-ranking.md` is a reference document for the discover-brand skill in Brand Voice, Tribe AI's plugin for Claude Cowork, kept in the anthropics/knowledge-work-plugins GitHub repository. It describes how to categorize, rank and prioritize the brand materials that discovery turns up. Every document or conversation is placed in one of five categories, each carrying a trust weight: AUTHORITATIVE at 1.0, which is the baseline, OPERATIONAL at 0.8, CONVERSATIONAL at 0.6, CONTEXTUAL at 0.3 and STALE at 0.1.